The Kit MCP, listed in the Claude marketplace for the creator email marketing service Kit, connects Claude directly to a user's Kit account. Once connected, the user can ask Claude about their audience, subscribers, broadcasts and performance, and then act right away. Actions named in the listing include tagging subscribers, managing segments, drafting and scheduling broadcasts, and enrolling contacts in sequences, with "and more" at the end of the list.